**Capping developer spend on a Claude apps gateway**

An organization that wants to limit how much each developer spends through a Claude apps gateway needs a way to manage caps and a check on inference traffic. The gateway supplies both: a `/v1/organizations/spend_limits` endpoint modeled on Anthropic's public Admin API, and enforcement per developer on `/v1/messages`. One optional block in `gateway.yaml` switches the pair on, and its name is `admin`.

```yaml
admin:
  read_keys:
    - { id: reporting, key: "${GATEWAY_ADMIN_READ_KEY}" }
```